**Comparing AI Learning Journeys: Managers, Frontline Teams and Power Users**

Anthropic's Enterprise AI Transformation Guide for Retail argues that AI success scales only with deep capability across every role in the organization. It assigns separate learning journeys to four audiences. Executive leadership is one of them, and the other three are compared here.

**Membership.** Middle management consists of category managers, digital marketing leads, store directors and customer service managers. Frontline teams are store associates, customer service reps and content creators. The remaining group is called power users and champions.

**Central aim.** Middle managers bridge strategy and execution. Frontline staff master AI as a daily tool. Power users and champions receive deep technical training.

**Content of the journey.**
- Managers identify high-value use cases in their own domains, drive adoption while keeping quality standards in place, measure impact, and give feedback that improves AI accuracy.
- Frontline teams use AI-powered product information and inventory lookup, partner with chatbots on routine inquiries, and generate on-brand content. They also learn when technology enhances human judgment and when it replaces it.
- Power users study advanced features and prompt engineering techniques for retail use cases.

**Relation to other staff.** The guide expects power users and champions to serve as resources for their colleagues, while it gives middle managers the task of driving adoption. Customer service shows the division between two of the groups: a customer service rep works alongside chatbots on routine inquiries, and a customer service manager looks for high-value use cases in that domain and measures the impact.